**The `dump_funcs` dispatch table**

`dump_funcs`, the dispatch table in toml 0.10.2's `encoder.py`, is a load-bearing extension point according to the run1-toml difference report in Anthropic's `code-migration-kit-with-claude-code` repository. Translation A, the rulebook-guided TypeScript port, kept it keyed by `_py_type` tags and constructors, mutated by subclasses as in Python:

```
Map<string|Function, DumpFunc>
```

Translation B, the scratch port, made it a `switch` in `dumpValue`, which dropped `TomlNumpyEncoder` entirely and left `TomlPreserveCommentEncoder` with a duck-typed `isCommentValue` that misclassifies any leaf object with a `dump` function as a comment. The verdict was "rulebook right". The rulebook had no mapping for type-keyed dicts, so the report said to canonize A's invention (Amendment 5).